**Losing standard Claude Desktop files during a 3P reset**

A cleanup aimed only at Claude Desktop on third-party (3P) can erase files that belong to standard Claude Desktop. This happens on a device where both modes run, because they share two folders in the user's home directory. Those shared locations are `~/Claude/` and `~/.claude/`, and whatever standard Claude Desktop keeps in them is deleted when the folders are.